**Submitting works now, but reading broke**

Claude had been reading order status from a print shop's job server. The developer then edited the rule so that Claude could also submit jobs, sending just `["POST"]`. Submissions went through, and the status lookups began to be refused.

The rule is a domain entry, an allow or block rule in a Claude Tag Bundle, edited through the Claude Tag API (beta, Claude Enterprise organizations only). Each list sent in an update replaces the stored list; nothing is merged. This holds for `methods`, `path_patterns`, and the other lists in `match`, so the request must name every item that the list should finally hold. In Python:

```python
client = anthropic.Anthropic()

domain = client.beta.organization.claude_tag.bundles.domains.update(
    "apr_01Tk7mWb4XcQ9dF2yLs8Vn3e",
    bundle_id="capp_011CZkZjLP1cWxj5EtMmdgbq",
    match={"methods": ["GET", "HEAD", "OPTIONS", "POST"]},
)
```

Lists that the update leaves out keep their stored values.